A device management specialist supports Claude Desktop on 3P (third-party deployments) connected to the Claude API with no custom base URL. A test group wants all tool definitions loaded up front for a comparison, so she needs to stop them from loading on demand.

The feature to disable is MCP tool search, on by default from Claude Desktop 1.49585.0 for Claude API, Google Cloud's Agent Platform, Amazon Bedrock and Amazon Bedrock Mantle deployments with no custom base URL. To turn it off, she sets `ENABLE_TOOL_SEARCH` to `false` in the `env` block of Claude Code managed settings on the device.

How she adds the key matters. New managed settings can replace Claude Desktop's policy, including the sandbox. She should therefore follow the procedure called "Add a key to Claude Code managed settings" when she makes the change.